**Q: Both an API key and an auth token are exported in my shell, plus a profile name. Which one does `ant` send?**

The API key, unless you pass `--profile` on a recent version. Anthropic's `ant` CLI takes the first match, and its order begins:

1. `ANTHROPIC_API_KEY` or `--api-key-stdin`
2. `ANTHROPIC_AUTH_TOKEN` or `--auth-token-stdin`
3. The profile named by `--profile` or `ANTHROPIC_PROFILE`
4. Workload Identity Federation environment variables

Cloud platform settings and the active or default profile on disk follow. From `ant` 2.17.0 there is an exception: the `--profile <name>` flag makes a request ignore `ANTHROPIC_API_KEY` and `ANTHROPIC_AUTH_TOKEN`. The `ANTHROPIC_PROFILE` variable has no such effect, so an exported key still wins over it. `ant beta:worker` ignores `--profile`.